Staged changes, guardrails, host approval, metrics taken from tool results, and marketplace scoping are the topics gathered in the skill `commerce-merchant-operations`. The shape of an eval case, the scorers, hostile fixtures and the run pattern are gathered in `commerce-evals`. A developer gets both by installing commerce-builder, Anthropic's Claude Code plugin for shopping and merchant agents in the anthropics/commerce-agents repository.